**New here. The knowledge graph folder in claude-cookbooks ships with reference data and scoring scripts, not just a notebook, right?**

Right. Anthropic's claude-cookbooks repository lays out `capabilities/knowledge_graph`, home of the Knowledge Graph Construction with Claude guide, in three parts. The tutorial itself is `guide.ipynb`, the main notebook. Reference data sits in `data/`, which contains gold-standard triples for evaluation; a triple is a graph statement that links two items through a relation. Scripts that score precision and recall are in `evaluation/`. For directions on carrying out the evaluation, read `evaluation/README.md`, which is where the guide puts its evaluation instructions.